The Desktop Extension Allowlist is a setting for Claude Team and Enterprise organizations, found under Admin settings > Connectors on the "Desktop" tab, that restricts which desktop extensions users can access. With "Allowlist" toggled off, all users in the organization can already access the Desktop Extension directory. They install ToolUniverse, the extension that gives Claude 600+ vetted scientific tools, with the steps for individual users: in the Claude Desktop App, open Settings > Extensions, click "Browse extensions", click "ToolUniverse" and click "Install".